A policy analyst has spent the morning drafting briefing notes with Claude and wants to know whether enough is left for an afternoon of revisions. She has been guessing from how long she has been working.

Claude for Government shows the answer directly. She signs in to the web portal in her browser and opens the **Usage** tab, which reports how much of her Claude allowance she has used and when it resets.

If she runs Claude Desktop 4.23118.0 or later, she can stay in the app and go to **Settings > Usage**. The section called **Your usage limits** has two entries. **Current session** is her 5-hour window, the limit on short bursts of use. **Weekly limit · All models** is her 7-day window, the limit across a whole week.